For a member's installed extension to keep running in Claude Desktop after a Team or Enterprise organization restricts extensions, the extension has to be on the organization's list and has to have come from the directory. It then stays usable while Claude Desktop is able to check it with claude.ai. These checks on existing desktop extensions (local MCP servers that members install in the app) happen whenever the organization has turned on its desktop extension allowlist, which appears as **Allowed extensions** in **Organization settings > Connectors**.